A platform lead at a logistics company supports two groups. One reaches Claude Code through the Claude API, and the other through Bedrock. A few contractors also run with telemetry disabled. He wants to write one internal guide to auto mode and asks whether its classifier, the component that reviews actions in that mode, starts from the same defaults for everyone.

From Claude Code 2.1.236 it does. The release of August 19, 2026 made the auto mode classifier on Bedrock, Vertex AI and Foundry, and in setups where telemetry is disabled, use the same defaults as on the Claude API. Those shared defaults include severity-scored classification.

His practical step is to have each person run `claude --version` and confirm 2.1.236 or later, since the alignment arrived with that version.